# Where Claude Cowork gets its context

A session in Claude Cowork can draw on three sources of background knowledge, and they differ in how dependable they are.

The first source is automatic memory. With memory turned on, Claude retains things from a person's conversations without being asked, and those memories also apply to Cowork tasks when the tasks run remotely. Both conditions matter: memory has to be on, and the task has to run remotely. This memory is not the context that reliably passes from one task to the next.

The other two sources are set up on purpose, and they are the ones that carry over reliably. *Global instructions* are a brief that applies to every Cowork session. *Projects* are workspaces in which Claude builds memory automatically from the conversations held inside them.

Global instructions and projects divide the job by subject. Global instructions describe the person, and a project describes what that person is working on. Each project is tied to one specific stream of work, for example a customer, a deliverable that recurs, or a launch.

The difference shows at the start of a session that belongs to no project. Such a session begins fresh, with two exceptions: the person's global instructions are present, and a remotely run task with memory on also has whatever Claude remembered by itself.

Most people adopt the two deliberate layers in order. They write global instructions first, then add projects as recurring work comes to light.